Workspace-level calls to Claude Models on Google Cloud (Anthropic managed) go to a base URL that names a project, a location and a workspace:

```text
https://claude.googleapis.com/v1/projects/{project}/locations/global/workspaces/{workspace}/invoke
```

With an SDK, you don't have to assemble that address yourself. A dedicated client builds it from your project, location and workspace ID, and the same client resolves your Google credentials. It is called `AnthropicGoogleCloud` in Python and TypeScript, and it is in beta.